A Console Admin API key (`sk-ant-admin01-...`) created on the Admin keys page of the Claude Console can't hold `read:compliance_user_data`. Reading user data such as chats or files from the Claude Compliance API calls for a Compliance Access Key (`sk-ant-api01-...`) created in claude.ai with that scope selected. When the Activity Feed is all the integration needs, point the Admin API key at `GET /v1/compliance/activities` instead.